A `tools` value in `agent_with_overrides` becomes the session's entire tool list in Claude Managed Agents (beta). Nothing from the agent's own list is added to it, because session overrides never merge with the agent's configuration. If an agent defines three tools and the override names only a fourth, the override leaves the session with that fourth tool alone. To end up with all four, the override has to list all four. Leaving `tools` out of the object is what inherits the agent's list unchanged.